**Q: Writing a sandbox profile for our Claude Desktop launcher on macOS. Which executables have to be allowed?**

Begin with Apple's `bsd.sb` profile and `process-fork`. On top of those, the sandbox of a corporate launcher for Claude Desktop on 3P must allow running and reading at least these programs:

- the Claude Code engine that Claude Desktop passes to the launcher, a path under `~/Library/Application Support/Claude-3p/claude-code/`
- `/bin/sh`, plus `/bin/bash`, because `/bin/sh` runs it
- `/usr/bin/plutil`
- the user's login shell
- your `apiKeyHelper` command, which prints a fresh gateway token
- whatever programs users' commands need, `git` for example

List each one by its resolved path. This is a minimum for programs only, and Claude Code also needs read, write and connect permissions elsewhere.